Profiles are the file-based way to configure Workload Identity Federation (WIF), the Claude Platform feature that exchanges an identity provider's JWT for a short-lived Anthropic access token. Each profile is a named configuration file, and two clients read it: the Claude SDK and the `ant` CLI. Two uses follow from keeping the settings in a file. Federation parameters can travel inside a container image, and an application can move from one environment to another with no code change.